Finding a document by its name and creating a brand-new document are tasks for which a user connects Google Drive to Claude alongside the document-editing connection. With only that editing connection in place, Claude works on the documents whose links the user supplies. This division is spelled out in the Claude marketplace listing for the Google Docs plugin, which points to Google Drive for those two extra abilities.